During an on-call shift at a media startup, Diego sees a monitoring job log "webhook deleted" whenever a lookup returns `404`. Nobody on the team remembers deleting anything.

The job is reading too much into the status code. It calls `GET /v1/organizations/webhooks/{webhook_endpoint_id}`, the Claude API's beta Get Organization Webhook Endpoint operation, which fetches a webhook endpoint owned by the organization rather than by a workspace. A `404` from this operation can have two causes that have nothing to do with deletion:

1. The request lacks the header `anthropic-beta: webhooks-2026-10-07`. The API then responds exactly as if it did not exist.
2. Anthropic has not yet turned on organization webhook endpoints for the organization.

Diego inspects the outgoing headers first and then finds out whether his organization has been enabled. He rewrites the log line to name both possibilities. Organizations with HIPAA readiness enabled do not have this feature.